Emailed login links are how paddlers get into a kayak-rental site. The developer now wants logged-in paddlers to attach their Claude account and asks what could go wrong.

An attacker can trick a browser into logging in to the wrong account, and an emailed sign-in link is one way to do it. Suppose a paddler opens such a link, lands in the attacker's account, and then adds Sign in with Claude (in beta). Claude is now linked to that account, and every later sign-in through Claude takes the paddler there.

Two measures on the form that starts the linking let the user notice the problem. The form displays the account's verified email address, so the paddler can see which account is about to be linked. The site also forbids other sites from showing the form in a frame.